**I assumed the LinkedIn Ads by Markifact plugin for Claude only pulls reports and can't actually build anything. Correct?**

No, it builds as well. According to the plugin's listing in the Claude marketplace, it relies on Markifact's LinkedIn Ads MCP, which creates campaigns and lead gen (lead generation) forms. It also produces ads in three formats: image, video and document. Reporting is one part of the plugin's job alongside creation and management.

Building does come with a condition. The listing says, "Every change waits for your approval." If you ask Claude for a new campaign with a video ad and a lead gen form, those changes are held until you sign off on them.